# Troubleshooting: my SSH or WSL Code session disappeared from Claude Desktop on 3P

**Symptom.** A Code session that ran on an SSH host or in WSL is no longer listed in Claude Desktop on third-party (3P), and no message explained why.

**Likely cause.** An administrator set `codeSessionRetentionIncludeSshAndWsl` to `true` (Claude Desktop 18.19841.0 or later) in the same source as `codeSessionRetentionDays`, the idle period for Code sessions. Only with that key does the period apply to SSH and WSL sessions. The app gives no warning or notice, and it has no way to restore the deleted session.

**Are my files gone?** No. Automatic deletion leaves every file on the host or inside the WSL distribution in place, including project files, worktrees, and the transcripts that Claude Code writes itself. For WSL, those transcripts are on your own device, since the distribution is.

**Can I get the conversation back?** Where resuming a saved session is available, start a new session from the transcript that is still on the host. The app then copies the conversation back to your device.

**What if there is no transcript?** Then the conversation is gone. Claude Code keeps these transcripts at any age by default, so check whether an age limit is set on that host or distribution. Two settings impose one:

- `cleanupPeriodDays`, in Claude Code managed settings
- `desktopSessionCleanupPeriodDays`, in Claude Code's user or managed settings

**For administrators.** Removing `codeSessionRetentionIncludeSshAndWsl`, or setting it to `false`, stops further deletion of SSH and WSL sessions. If you change the age limit through managed settings, follow the procedure "Add a key to Claude Code managed settings", because new managed settings can replace Claude Desktop's policy, including the sandbox.